**Surely the session's cost is just the sum of what its threads cost? I planned to skip the session field and compute it myself.**

That computation gives you the wrong number. In Claude Managed Agents (beta), the per-thread `usage.list_cost` figures do not sum to the session total, for two reasons. The session figure additionally includes session running time, and every figure is rounded independently, so the rounded parts don't line up with the rounded whole.

Read the session-level `usage.list_cost` whenever you need the total, because that value is authoritative. Per-thread figures remain useful for seeing which threads consumed more, bearing in mind that `usage` is an optional field on a thread.